Claude Platform (the Claude API, its SDKs and its tools) does not include an embedding model made by Anthropic. Text embeddings, the numerical representations of text used to measure semantic similarity, therefore come from a third-party vendor. Anthropic's documentation walks through Voyage AI by MongoDB, a provider with a wide variety of models and capabilities, as its example. That choice is an illustration, and Anthropic advises developers to assess a variety of embeddings vendors to find the best fit for their specific use case.